After upgrading the Anthropic Python SDK to v1.0, a job-board scraper breaks in one place only. The call that passes a hand-written schema dictionary raises a `TypeError`, while the call that passes a Pydantic class named `JobPosting` runs as before.

Both calls use JSON outputs, the Claude API feature that makes Claude's response follow a schema. In Python SDK v1.0 and later, the result depends on what is passed:

| Argument | Result |
| --- | --- |
| Schema dictionary as `output_format={...}` | Raises `TypeError` |
| Pydantic model as `output_format=Model` to `parse()` or `stream()` | Works unchanged, no beta header |

The dictionary call needs `output_config` instead, since `output_config.format` is where the API now takes the schema. The Pydantic call, `output_format=JobPosting`, can stay, because the SDK sends it as `output_config` on the developer's behalf.